A developer of a real estate listing writer added a header that identifies the brokerage on each Claude API call and expected the charges to move to that brokerage. They still appear on his own organization's bill.

In Linked billing, a beta feature on the Claude API, identifying the customer and choosing the payer are separate steps. Every request that the app's operator service account (a non-human account in his Claude organization) sends for a linked customer names that customer's user profile in the `anthropic-user-profile-id` header. The user profile is the record that stands for the brokerage. The payer is decided by the request body, which for a customer-paid request includes this field:

```json
{"billing_policy": {"bill_to": "user_profile"}}
```

Without `billing_policy`, the developer pays. Requests that send it need the beta header `user-profiles-billing-2026-10-01`.